**Q: Getting `AssertionError: ELEVENLABS_API_KEY is not set` in the Claude voice assistant cookbook. Fix?**

The ElevenLabs <> Claude cookbook in Anthropic's claude-cookbooks repository gives the same checklist for that error and for `AssertionError: ANTHROPIC_API_KEY is not set`.

First, verify that the example environment file was copied to `.env`:

```bash
cp .env.example .env
```

Next, edit `.env` and ensure that both `ELEVENLABS_API_KEY` and `ANTHROPIC_API_KEY` are set correctly, then look for typos or extra spaces in the keys. Last, confirm that the ElevenLabs key has the required permissions: text to speech, speech to text, read access on voices and read access on models.